monday.com's HR agent team covers the workflow "From job post to hire" with four AI agents, per an August 2026 claude.com article. The Resume Screener scores applications, surfaces top candidates, and sends rejections. The Interview Scheduler handles all scheduling and confirmations. The Hiring Coordinator keeps all stakeholders updated throughout the process, so there is always a human in the loop. The Feedback Manager collects structured interviewer feedback automatically.